**Q: I'm designing a table for our Claude Tag channels and planned to make the `slch_` ID my primary key. Good idea?**

Use Slack's own IDs as the key instead. The Claude Tag API (beta, for Claude Enterprise organizations) issues `slch_` IDs for channels and `slws_` IDs for workspaces. Those IDs change when a record is removed and set up again, or when a channel's record is replaced. The old ID then returns `404`.

With Slack's IDs saved, you can look the channel up again. Call List Slack Channels with `slack_workspace_id` and `slack_channel_id`. One item means that the channel is set up, and it gives you the current ID. A channel object carries the two values to save under `slack`, as `workspace_id` and `channel_id`.